An engineer writing mock streams to test an infrastructure planning bot needs the exact event order of a reply that includes Claude's reasoning summary. With `thinking` set to `{"type": "adaptive", "display": "summarized"}`, a shortened Messages API stream from `claude-opus-5-6` in which Claude thinks runs as follows:

1. `message_start`.
2. `content_block_start` at index 0 with `{"type": "thinking", "thinking": "", "signature": ""}`.
3. A `content_block_delta` of type `thinking_delta`, carrying the summary text.
4. A `signature_delta`, holding the signature that the API uses to verify the block's integrity.
5. `content_block_stop` for index 0.
6. A `text` block at index 1, with its start event, `text_delta` content and stop event.
7. `message_delta` with `stop_reason` set to `end_turn`, then `message_stop`.

The test suite also needs a case without the thinking block, since Claude determines whether to think, and should allow `ping` events throughout.